A travel agency's operations lead, Tomás, keeps a hand-made spreadsheet of what Claude may do on websites for his booking staff, and it keeps going stale. The Compliance API's effective organization settings (`GET /v1/compliance/organizations/{organization_id}/settings`) give him the enforced state in five booleans:

- `built_in_browser_enabled` ("Built-in browser"): Claude can use the Claude desktop app's built-in browser to open websites.
- `built_in_browser_data_import_enabled` ("Import cookies from other browsers"): members can import cookies and site data from other browsers into it.
- `browser_captcha_attempts_enabled`: members can have Claude try to solve CAPTCHAs and other human verification challenges in a browser.
- `browser_sign_in_code_lookup_enabled`: members can have Claude find and use one-time sign-in codes in a browser.
- `claude_in_chrome_enabled` ("Claude in Chrome"): members can use Claude in Chrome.

The quoted admin labels can change and can differ between organizations. Limits that come from a member's role are not reflected in these values.